**Test plan: exposing history edits in a Claude Opus 5.5 harness**

*Goal.* Find any place where our Claude API harness alters the system prompt, tool list or earlier messages after a thinking block was produced. The preserved-thinking check reports such edits as a 400 containing "The block is bound to a different conversation."

*Setup.* Claude Opus 5.5, like Claude Fable 5.1, does not enforce the check for every account. Leaving `prefix_mismatch_behavior` unset makes the 400 only possible, so a passing test would prove little. (On Bedrock and Vertex, that possible 400 applies to accounts and projects that first used Claude there on or after August 31, 2026, and earlier ones might or might not get it.) The value `"error"` always produces the 400, so tests set it, with its beta header:

```
anthropic-beta: thinking-binding-controls-2026-08-01
thinking.block_binding.prefix_mismatch_behavior: "error"
```

*Cases.*

1. **Edited message.** Expect the 400. Do not assert an exact string: a sentence naming the first changed message may or may not be appended, and a sentence naming the beta header is appended when that header was not sent.
2. **Identical resend.** Expect the same failure, because repeating the body never resolves it. The harness must change the request before retrying.
3. **Token counting.** The caller of `count_tokens` must handle this 400, which that endpoint can also return.
4. **Message Batches API.** With the setting unset, a batch item does not fail the check: failing blocks are dropped or, on some models, can pass through. Only `prefix_mismatch_behavior: "error"` makes the item come back `errored`, so batch tests without it would hide history edits.